A user who asks Claude Code for a general balance, a transaction history or a look through the ledger is not supposed to set off the gap workflow in the TRES Finance plugin. An explicit request about reconciliation gaps (mismatches between the ledger and on-chain balances) is needed, such as "view gaps for today", "plug the reconciliation gaps for ETH" or "close the recon gaps". Only requests of that kind, to view or to close gaps, are meant to activate the `tres-recon-gaps` skill.